`/hookify`, the hookify plugin's command for creating behavior rules, tells Claude to present its findings through the AskUserQuestion tool in three questions. The first, headed "Create Rules", is a multi-select listing at most 4 detected behaviors. The second asks, for each selected behavior, whether to "Just warn" or "Block operation". The third asks which patterns should trigger the rule, shows the detected patterns, and allows the user to refine them or add more.